**Postmortem: three faults in a chat-based deployment helper on Claude Fable 5.1**

Our helper runs commands through tools, and its chat window collapses their output. After launch we traced three complaints to our own integration.

**Fault 1: no visible progress.** We checked the client before touching the prompt. Claude Fable 5.1 returns its notes between tool calls as progress-update `thinking` blocks, and we had left `thinking.display` at its default, `"omitted"`, which leaves them empty. We set `display: "updates"` (beta, header `thinking-display-updates-2026-08-18`) and now show each non-empty block as a status line. `"summarized"` would also have delivered them, together with summarized reasoning. Next we deleted an old system prompt line, "hold all findings for the final response." Adding a line that requests updates would have been the third step, and we didn't need it.

**Fault 2: references to output nobody could see.** Claude Fable 5.1 ran commands to "show" users logs that our window hid. Now, whenever we return hidden output, we follow it with a turn-scoped system message, a `role: "system"` entry in `messages` with `clear_at: "next_user_message"` (beta, header `mid-conversation-system-clear-at-2026-08-21`):

```text
Only you see that command's output — the user's terminal shows at most a few lines of it. If the user needs to read any of it, put it in your reply.
```

**Fault 3: failed requests.** Our first version of that fix deleted older copies of the note between requests, and calls began failing with `bound to a different conversation`. Deleting a copy is an edit to an earlier turn. The remedy was to keep the history append-only: add new messages at the end and leave existing ones unchanged.